To hear when a customer-owned storage bucket fails or again passes Anthropic's daily check, or when your key management service (KMS) keeps refusing a customer-managed encryption key and when that key works again, subscribe through the Claude API's organization webhooks beta. A third group concerns restrictions and bans on user profiles, though its delivery isn't live. An endpoint gets only the types it names, and other types exist beyond these groups. The names go in `enabled_events` at creation or on update.